Release notes for a parking app get written late and in a hurry. A Go developer on the team would like an agent to read the code repository every Thursday and draft them, and he is listing what he has to supply.

A scheduled deployment in Claude Managed Agents (beta) starts agent sessions on a cron timetable. Creating one means passing the session configuration needed for execution plus a `schedule`, spelled `Schedule` in the Go and C# SDKs. Agent configuration and environment configuration are required, as is at least one initial event that starts the work. Files, GitHub, memory stores, and vaults are optional additions.

His choice of environment matters here. `file` and `github_repository` resources require a cloud environment, so to attach the repository he points the deployment at a cloud environment and not at a self-hosted one.